`cma_server` is the name of both the PostgreSQL role and the database that a self-hosted Claude Managed Agents server uses in a Kubernetes install. Generate the role's password with `openssl rand -hex 32`. Then connect to the database server as an administrator, for example with `psql`, and run this SQL with the password in place of `...`:

```sql
CREATE ROLE cma_server LOGIN PASSWORD '...';
GRANT cma_server TO CURRENT_USER;
CREATE DATABASE cma_server OWNER cma_server;
```